To make it friendly for staff, a support operations administrator named the company's ticket server `Help Desk (EU)` in the Claude Code policy, and pasted its URL from a formatted chat message. The server doesn't load.

Claude Code checks names and characters in every `managedMcpServers` entry, the managed setting that provides remote MCP servers to all users from v2.1.259 on. A server name may use only letters, numbers, hyphens and underscores, so the spaces and parentheses fail. No key or value may contain control characters or invisible formatting characters, so the pasted URL deserves a look as well. An entry that fails is dropped, `/status` shows a notice, and other entries keep loading.

He retypes the entry by hand with a valid name:

```json
{
  "managedMcpServers": {
    "help-desk_eu": {
      "type": "http",
      "url": "https://mcp.example.com/mcp"
    }
  }
}
```